**Which settings matter most at first setup of a Claude Enterprise org?**

Anthropic's webinar "Configuring Claude: Guidance for Enterprise Admins" names these as the ones that matter most when you first set up your org:

- SSO and SCIM
- roles and permissions
- connectors, skills and plugins
- model defaults and data settings
- the per-product settings for the Claude app, Cowork and Claude Code

The Anthropic Customer Success team walks through these hands-on in the webinar, which consists mostly of demos and sets aside time for live Q&A. The per-product settings in the last item cover three named products: the Claude app, Cowork and Claude Code.